**Why do some supported model IDs end in digits like a date?**

*I'm tidying a config of Claude models that support structured outputs. My validation regex assumes every ID looks like `claude-opus-5-6`. Will anything break that pattern with a date on the end?*

Two IDs will. Among the models that support structured outputs, the Claude Platform feature that makes a response follow your JSON schema, these carry a date suffix:

- `claude-haiku-4-5-20251001`
- `claude-opus-4-5-20251101`

The two suffixes differ: the Haiku 4.5 ID ends in `20251001`, while the Opus 4.5 ID ends in `20251101`. The other supported IDs have no date, for example `claude-haiku-5-5`, `claude-opus-4-6` and `claude-sonnet-4-6`. Adjust the regex so that it accepts both dated strings in full.